A game studio's platform engineer already manages Managed Agents resources in Terraform under an everyday workspace login. Now he needs the same configuration to create a workspace for the research team, which is an organization-level job.

On the Claude API, the Anthropic Terraform provider covers this with an additional provider block that has an alias. He first signs in with `ant auth login --profile admin --scope org:admin`, then names that profile in the block's `profile` argument. This organization-level block can't set `workspace_id`. Every organization resource or data source selects it through its `provider` line:

```hcl
provider "anthropic" {
  alias           = "admin"
  organization_id = var.organization_id
  profile         = "admin"
}

resource "anthropic_workspace" "research" {
  provider = anthropic.admin
  name     = "research"
}
```

A resource that omits `provider = anthropic.admin` uses the unaliased default block. Because the admin login became the active profile, he runs `ant profile activate default` to put that default block back on his workspace login.